Plugin activity and connector activity across an organization are separate beta analytics listings in anthropic-sdk-go, the Anthropic Go SDK. Plugin records (`anthropic.BetaAnalyticsPluginActivity`) are served by GET /v1/organizations/analytics/plugins, which corresponds to `client.Beta.Organization.Analytics.Plugins.List`. Connector records (`anthropic.BetaAnalyticsConnectorActivity`) are served by GET /v1/organizations/analytics/connectors, which corresponds to `client.Beta.Organization.Analytics.Connectors.List`.

```go
// client is the SDK client and ctx is a context.Context.
// pluginQuery is an anthropic.BetaOrganizationAnalyticsPluginListParams value.
plugins, err := client.Beta.Organization.Analytics.Plugins.List(ctx, pluginQuery)

// connectorQuery is an anthropic.BetaOrganizationAnalyticsConnectorListParams value.
connectors, err := client.Beta.Organization.Analytics.Connectors.List(ctx, connectorQuery)
```